**Q: Customers write the tickets my support agent reads. Why would `auto` be OK on `write` and `web_fetch`?**

The reason is how little a ticket can achieve with them. Take these two Python `configs` entries from the agent toolset of a Claude Managed Agents (beta) support agent:

```python
{
    "name": "write",
    "enabled": True,
    "permission_policy": {"type": "auto"},
},
{
    "name": "web_fetch",
    "enabled": True,
    "allowed_domains": ["help.example.com"],
    "permission_policy": {"type": "auto"},
},
```

If a customer's ticket leads the agent to use these tools, it can only change files in the sandbox or open help center pages. Neither tool needs `always_ask`, which holds each call for approval. With `auto`, the server allows a call, denies it or pauses for approval. The reasoning for `web_fetch` depends on the `allowed_domains` list, so keep it set.